**Q: When I test a Claude Approvals classifier in Claude Code, who decides what the correct answer is? Does Claude work that out?**

You decide. After you run `/eval-builder classifier` with your custom classifier's name, Claude helps you pick past pull requests to use as test cases. For each one, you say which answer the classifier should give. The eval then runs the classifier on those pull requests and shows how many of its answers were right.

A run for a classifier called `change_risk` starts like this:

```text
/eval-builder classifier change_risk
```

The classifier's `outputs` key must use `criteria` or `ordinal` types, and the eval counts toward your usage. `/eval-builder` is in public beta, for Claude subscriptions on Claude Code v2.1.346 or later.